`browser_toolset_20260801` is the Claude Messages API browser toolset, and its members include `type`, `key`, `hold_key`, `form_input`, `file_upload`, `javascript_exec` and `wait`. Each has a dedicated key in the entry's `configs` object, with config types such as `BrowserTypeConfig`, `BrowserFileUploadConfig` and `BrowserJavaScriptExecConfig`. The member key `type` inside `configs` is distinct from the top-level `type` field that names the toolset. Members without a key keep their defaults.